**Every case in my eval got read and approved. Doesn't that prove it's big enough for prompt optimization on my Claude app?**

Approval shows that the set was reviewable. It doesn't show that the eval can detect the change you're after. When you plan to hill-climb (change the app repeatedly to raise the score), put two numbers side by side: the eval's noise floor and the size of improvement you would act on. For a pass rate, the noise floor is about `1/sqrt(n·reps)`, with `n` cases and `reps` runs of each. Suppose you'd ship a prompt for a 5-point gain and you have 25 cases × 2 reps. Noise of about ±14 points would hide that gain, so add cases or reps first.